A custom skill in Claude Cowork saves a task together with the user's own rules for it, such as brand word counts and voice references. After telling Claude those rules, the user asks:

```
Make what we've done in this task so far into a skill called /repurpose-webinar.
```

The user then reviews the skill and saves it if Claude hasn't already. From then on it runs with those standards, and sharing it with teammates gives every content writer the same baseline.